A slash command that asks questions and then generates configuration both gathers answers and writes a file, and the example commands in the plugin-dev plugin's command-development skill name a tool for each job in their frontmatter:

```markdown
---
description: Multi-question configuration
allowed-tools: AskUserQuestion, Write
---
```

For a deletion that the user must first confirm, the line reads `allowed-tools: AskUserQuestion, Bash`. These Claude Code examples come from the skill's interactive-commands reference in anthropics/claude-plugins-official, where `AskUserQuestion` is listed in the `allowed-tools` field alongside the tools that carry out the user's choices.